To list Zoom Whiteboard sessions, list the activities in them, or download an activity file, an integration uses the Whiteboard archiving endpoints. The Zoom plugin in Anthropic's knowledge-work-plugins repository pairs them with granular OAuth scopes in its reference, giving a plain and an `:admin` form for each.

| Endpoint | Scopes |
|---|---|
| List whiteboards sessions | `whiteboard:read:list_sessions`, `whiteboard:read:list_sessions:admin` |
| List whiteboard sessions activities | `whiteboard:read:session`, `whiteboard:read:session:admin` |
| Download Whiteboards activity file | `whiteboard:read:archived_file`, `whiteboard:read:archived_file:admin` |